**Building a footnote from a plain text citation**

For a school library's homework helper, Fatima wants each answer followed by the quoted passage and the name of the handout it came from. So far she has prompted Claude to write out the quotes, which adds output tokens and therefore cost.

Claude API citations, supported on all current Claude models, return this as structured data. When the document is plain text with `"citations": {"enabled": True}`, each citation has the type `char_location`. It includes `cited_text`, the passage quoted from the document, and `document_title`, the `title` given on the document block. One from the Claude Cookbook's example with `claude-sonnet-5-5`:

```json
{
  "type": "char_location",
  "cited_text": "Points expire 12 months after they are earned. ",
  "document_title": "Loyalty Program Details"
}
```

Fatima gives every handout a readable `title`, then prints `cited_text` and `document_title` as the footnote.